A web app built on the Zoom Video SDK has to join the session before it asks for the media stream. Creating the client and calling `init` are not enough, because on Web the stream call is valid only once `join` has taken place. The partner-built Zoom plugin in Anthropic's knowledge-work-plugins repository flags the point in its session lifecycle reference under the heading "Common Gotcha: `getMediaStream()` Timing". The call that must wait is this one:

```
client.getMediaStream()
```